An engineer building a proof-checking pipeline notices that her checking agent approves nearly everything, especially when she hands it the solver's long chain of attempts and second thoughts. The math-olympiad skill, in Anthropic's anthropics/claude-plugins-official repository, puts this problem first in its list of "five things that change outcomes": strip the solver's thinking before verifying. Its reason is that a verifier that sees the reasoning is biased toward agreement. The remedy is a verifier agent started in a fresh context and given only the cleaned proof. In the skill's workflow, cleaning removes all thinking-block content, prose such as "Let me try..." or "Actually wait...", and all false starts, leaving the problem statement and the clean final argument. The verifier never sees how the solver got there.